To make a creator's selfie look as though the user retouched it themselves, keeping its lighting, grain, color cast, slight blur and "phone selfie" quality, the image model has to alter only the requested region. The QuickDesign skill in anthropics/claude-plugins-community says `nano-banana-2` is nudged toward that in-place modification by wording such as "Edit @Image1: add a sneaker held in her right hand. Keep everything else identical.", where `@Image1` is the avatar photo. Its avatar reference calls this edit-style prompting.